A security analyst at a law firm opens her observability dashboard hoping to read the web pages Claude pulled up while an associate drafted a memo in Word. She finds short summaries where she expected page text.

This is how Claude for M365 (the Claude add-ins for Excel, PowerPoint, Word, and Outlook) reports web tools to a custom OpenTelemetry collector. The tool output of a web search contains two things: how many results came back, and the API's error code, or `ok`. The tool output of a web fetch contains that same code, the host of the address, and the length of the page's data in characters. For a PDF, the length counts its base64 text. Search results and page text are never part of either output. To learn what was requested, she can read the tool inputs, which hold the search words and the fetched address when the call has a tool span.